A developer at a logistics firm has finished a small tool that works with Zoom, but coworkers report that nobody except the account administrator can open it. She wants to know how to get it to the whole staff.

Her question is a common one, and the Zoom plugin for Claude has a guide for it. The plugin lives at `partner-built/zoom-plugin` in Anthropic's `knowledge-work-plugins` GitHub repository and helps plan, build, and debug Zoom integrations. Its use-case guide is titled "Enterprise App Deployment (Account-Wide Install / Approval)". The guide covers questions that come up frequently in forums: "How do I deploy an app to an entire company?", "How do I allow other users to use my app?", and "Why can only the admin use it?" The third question matches her problem, and the first two match her goal. The file is `skills/general/use-cases/enterprise-app-deployment.md` inside the plugin directory.